**Q: I've supervised a clinic for years, and I'm a little surprised a setup interview would question my citations. Why does Anthropic's legal-clinic plugin bother double-checking legal facts at that stage?**

Because of where the answers end up. The `cold-start-interview` skill, the supervising attorney's one-time setup for the `legal-clinic` plugin in the anthropics/claude-for-legal repository, writes the clinic's context into a CLAUDE.md file that every other skill reads, as does each student's `/ramp` onboarding. The skill's stated reason is that "A wrong fact written into CLAUDE.md propagates into every future output." It describes catching the error during setup as "one of the highest-leverage moments in the product." For that reason Claude is told to sanity-check citations, deadlines and thresholds where it can before recording them, and to ask you which version belongs in the profile when there is a conflict.